**Q: We look back at past severe weather events fairly often. Which kinds of history can the Vaisala Xweather plugin for Claude pull up?**

Three tools in the Vaisala Xweather plugin carry "historical" in their names, and they cover hail, lightning and tropical cyclones. As given in the plugin's Claude marketplace listing, they are `xweather_get_historical_hail`, `xweather_get_historical_lightning_strikes` and `xweather_get_historical_tropical_cyclones`. Historical weather is one of the three time frames that the listing says the plugin serves, alongside real-time and forecast weather. Hail also appears on the forward-looking side through `xweather_get_forecast_hail_threats`, whereas lightning is named in only one of the 21 tools, the historical lightning strikes tool.